**Q: New here. The SDK has `memories` and also `memory_versions`. Why would I ever need the second?**

In a Claude Managed Agents memory store (beta), `memories` works with what the agent currently remembers, while `memory_versions` works with the immutable snapshots (`memver_...`) that each change leaves behind. The version endpoints cover three jobs:

- **Auditing:** find out who changed what, and when.
- **Inspecting or restoring:** read an earlier snapshot of a memory, and use its content to roll back.
- **Redacting:** scrub sensitive content out of history while the audit trail is preserved.

In Python, this lists one memory's history, newest first:

```python
versions = client.beta.memory_stores.memory_versions.list(
    store.id,
    memory_id=mem.id,
)
for version in versions:
    print(f"{version.id}: {version.operation}")
```

Restoring has no endpoint of its own: you retrieve a version and write its `content` back yourself.